**Q: Claude Haiku 4.5 accepted my request with `code_execution_20260120` just fine, so it supports programmatic tool calling, doesn't it?**

No. Accepting the tool version and supporting the feature are separate things. Claude Haiku 4.5 takes the code execution tool at `code_execution_20260120` and later versions, yet it doesn't support programmatic tool calling, where Claude invokes your tools from code in the code execution container.

For a Haiku model with this feature, use Claude Haiku 5.5, the only Haiku version on the supported list. It is available through the Messages API on all four platforms that offer programmatic tool calling: the Claude API, Claude Platform on AWS, Claude Models on Google Cloud (Anthropic managed), and Microsoft Foundry (hosted on Anthropic).